**Consulting another model in the middle of a turn**

At points such as planning or a final review, the primary thread of a Claude Managed Agents session can consult another model while a turn is still in progress. One condition applies to the model being consulted: its capability matches or exceeds that of the agent's own model. The cost of these consultations follows the consulted model's rates. Anthropic's August 7, 2026 update to Claude Managed Agents calls this model the session's advisor.